**Is Claude's NPI Registry connector only for billing staff, or would other teams at our health system get something out of it?**

Many roles can use it to work with National Provider Identifier (NPI) records. Healthcare administrators verify credentials, validate billing information and maintain provider directories. Healthcare IT developers build provider lookup features and validate NPIs in EHR systems. Compliance officers review the license numbers and states on a record, validate NPIs for regulatory submissions and audit enrollment data. Medical affairs teams locate key opinion leaders, recruiters find providers by specialty and location, clinical research coordinators check US-based trial investigators, and health services researchers analyze provider distribution. For all of them, an NPI record is not proof of a license, which the state licensing board confirms.